**Q: AskUserQuestion option labels: how long?**

One to five words. That is the recommendation in the interactive-commands reference of the command-development skill, part of the plugin-dev plugin in anthropics/claude-plugins-official. AskUserQuestion is the tool a Claude Code slash command uses to offer choices, and the label is the short name of each choice.

Length is one of three rules for labels. They should also be specific and descriptive, and they should carry no jargon without context. Labels such as "PostgreSQL", "OAuth 2.0" and "GitHub Actions" fit the word limit and name the actual choice, while "Option 1" is short enough but is not descriptive. Explanation of what a choice means goes in the option's separate `description` field.